**`Plugin directory not found at path: <path>` versus the hook error in Claude Code**

`Plugin directory not found at path: <path>` is a Claude Code message about a marketplace entry, a marketplace being a catalog that Claude Code installs plugins from. It should not be confused with `Plugin directory does not exist: <path>`, a separate error raised by a plugin's hook. That hook error appears when the directory the session loaded the hooks from is no longer on disk, and its first fix is `/reload-plugins`.